**Guarding against false `refresh_token` claims in MCP client registration**

Domain allowlists, reputation checks and verification requirements are examples of extra restrictions that an Authorization Server MAY apply before issuing a refresh token to a Model Context Protocol (MCP) client. They exist because clients describe themselves: an attacker seeking long-lived tokens can register a client whose metadata declares support for the `refresh_token` grant. Trusting that declaration alone may not be enough. The concern and these optional measures come from the security considerations of SEP-2207, created 2026-02-04.